**Q: I've always figured batch jobs need uniform requests. Do I need one Claude batch for image prompts and another for plain text?**

No, one batch can hold both. The Claude Cookbook's Message Batches API tutorial (October 8, 2024) put a simple question, an image analysis, a request with a system prompt and a multi-turn conversation in a single batch, and all four came back `succeeded`. Each request carries its own `params`. This Python SDK snippet (beta namespace) submits two of the four:

```python
import anthropic

client = anthropic.Anthropic()
response = client.beta.messages.batches.create(requests=[
    {"custom_id": "simple-question", "params": {
        "model": "claude-sonnet-5-5", "max_tokens": 1024,
        "messages": [{"role": "user", "content": "What is quantum computing?"}]}},
    {"custom_id": "system-prompt", "params": {
        "model": "claude-sonnet-5-5", "max_tokens": 1024,
        "system": "You are a helpful science teacher.",
        "messages": [{"role": "user", "content": "Explain gravity to a 5-year-old."}]}},
])
```